A technology reporter is drafting a piece on whether AI can find serious holes in the software almost everyone uses, rather than in toy programs. He wants a documented account from a lab that tried.

Anthropic published one on October 27, 2026, titled "Discovering and exploiting vulnerabilities in critical, real-world software with Claude." Anthropic reported that over the previous few months it had used an unreleased, internal research model to find critical vulnerabilities in some of the world's most widely used software, such as browsers and operating systems. The article shares details of five attack chains, which led to remote code execution and other critical impacts with little to no user interaction. For accuracy, the reporter should note that the results came from that internal research model, which Anthropic described as unreleased.